One secret string turned up in a screenshot attached to a bug report at a dog-walking marketplace. The developer needs to decide how big the cleanup is.

The string is a token for the company's MCP tunnel in Claude Enterprise, which offers two procedures. The leaked-token response is for situations where none of the compromise cases applies. The compromise response shuts the tunnel down and replaces it.

Two token conditions move the leak to the compromise response. The first is that a connect token and a setup token could both have been exposed. The second is that two attempts to revoke the leaked token have failed. If the screenshot showed a single token and no other compromise case fits, such as a possibly exposed private key or a suspected intruder, the developer follows the leaked-token response, switching if revocation fails twice.